Leila administers Claude Code for a data team and wrote a hook that blanks out certain strings. It was a UserPromptSubmit hook, and it used to act on the output of scripts that Claude runs in Code Mode. After an upgrade, those strings show up in script output again.

Claude Code 2.1.328 is the cause: Code Mode stopped running UserPromptSubmit hooks on scripts' output. Making the hook a managed one does not bring the old behavior back, since managed UserPromptSubmit hooks are skipped for that output as well.

The fix is to move the redaction to a different hook type. Leila writes a PostToolUse hook that returns `updatedToolOutput`, which is the route Claude Code 2.1.328 gives for redacting what Code Mode scripts produce.